CoinGecko's connector for Claude supplies four real-time figures for a coin: its price, its market cap, its trading volume and its rank. According to the connector's listing in the Claude marketplace on claude.com, this data is available for 20,000+ coins. The figures are part of the live crypto market data that the connector brings into Claude.